While planning for outages of the alerting tools themselves, an infrastructure engineer asks what happens if the pager can't be reached, or if Slack is down. The fictional policy in anthropics/oncall-kit's `examples/run1-webshop/ONCALL.md` names a path for each.

With no pager reachable, fallback alerting is an @-mention of `@eng-escalation` in `#checkout-oncall`. The policy records the weakness openly as an accepted limitation: @-mentions don't penetrate DND (Do Not Disturb), so this is business-hours-grade coverage, chosen knowingly. The engineer should not expect it to get through to someone who has DND on overnight.

For a Slack outage, the out-of-band path is the pager's own incident notes plus the bridge line in the incident-response handbook. The example dates that decision 2026-06-02.